A corrected MCP tunnel domain or ID in Claude Enterprise must not be deployed at the moment it is edited. On an install managed by Argo CD, the feature that would break this rule is automated sync, which rolls out every edit right away, so switching it off comes first. The same installs also need `setup.skip` set to `false`, and its existing value should be written down before that change.